**Q: Got a `nextCursor` string in an MCP template listing. Should I parse it, and does it guarantee there's another page?**

No on both counts. In the Model Context Protocol 2026-07-28 schema, `nextCursor` is an optional string on `ListResourceTemplatesResult`, the result a server returns for `resources/templates/list`. It is an opaque token that represents the pagination position after the last returned result, so it is not something for your client to decode or interpret, even when it looks readable, as in `"nextCursor": "next-page-cursor"`.

Its presence means that there may be more results available, which is weaker than a guarantee. Because the field is optional, your client also has to handle results that arrive without it.